**Q: When a user hits Stop, I want the messages they had lined up to go away too, not only the running work. Can an interrupt do that?**

It can if you ask for it. Version 0.3.219 of the Claude Agent SDK for TypeScript added `cancel_queued` to the interrupt control request. It cancels queued and pending-dispatch messages alongside the abort. The associated capability is named `interrupt_cancel_queued_v1`.

The field is opt-in, so you have to set `cancel_queued` on the interrupt control request to get this behavior. For a Stop button meant to clear both the current work and the waiting messages, that is the field to use.